# Questions and answers about a `modernize-transform` session

These answers describe the instructions in `modernize-transform`, the command in Anthropic's Code Modernization plugin (claude-plugins-official repository) that rewrites one legacy module in a target stack.

**What happens if I leave out the module or the target stack?**
Claude is told to read `analysis/$system/MODERNIZATION_BRIEF.md`. The target stack is the one the brief names. The module is the first one, in the earliest phase whose `Command:` is `transform`, that has no `TRANSFORMATION_NOTES.md` yet. If there is no brief, `INTENT.md` supplies the target. Claude is told to state its choice.

**Can Claude depart from the brief?**
The command calls the brief binding. The phase covering the module fixes the scope, entry criteria and exit criteria, and edits the user made also bind. An entry criterion that is not yet met becomes the next task: "meet it, never re-plan around it." If no phase lists the module, Claude is told to stop and ask which phase it is.

**How do tests connect to business rules?**
The test-engineer subagent names the `RULE-NNN` id(s) that each characterization test pins, taken from `analysis/$system/BUSINESS_RULES.md`, in the test's name or a one-line comment, so the trace can find it. A characterization test records an observable legacy behavior with concrete input and expected output. The user must say yes to the test file before work continues.

**Should anything still be running when the session ends?**
No. Subagents are to run in the foreground, with Claude waiting for each result and never ending its turn while one is active. Servers and other processes that Claude started, for example a watcher or a legacy app on a local port, are to be stopped before it finishes, and Claude is told to report that.